**Epiq AI in the Claude marketplace: purpose, method and tools**

Epiq AI is a plugin listed in the Claude marketplace at claude.com/marketplace/plugins/epiq-ai. The listing sums up the plugin in one line: "Accelerate fact research in legal and compliance matters in Epiq AI". It says the plugin speeds up that research by surfacing Epiq AI™ project and matter information directly in Claude, so that a person working in Claude sees information that belongs to their Epiq AI projects and matters.

The method of working with that information is ordinary language. According to the listing, users discover and analyze key information and documents using natural language queries, meaning questions and requests written in everyday words. Two activities are named there, discovery and analysis, and both apply to information as well as to documents.

Five tools, the named operations that the plugin provides, come with Epiq AI for Claude. Their names fall into two groups by prefix.

Three begin with `list_`:

- `list_collections`
- `list_my_accounts`
- `list_projects`

Two begin with `search_`:

- `search_documents`
- `search_entities`

The vocabulary of the tool names overlaps with the listing's own description. Projects appear both in the phrase "project and matter information" and in `list_projects`, and documents appear both in the claim about natural language queries and in `search_documents`. The remaining three names refer to collections, the user's accounts and entities.